# A conversation about reusing browser-agent code for a desktop agent

Two engineers are porting a TypeScript agent from the Claude SDK browser toolset to the computer toolset. Both classes are in beta in the Python and TypeScript SDKs.

**Ana:** Our wrapper builds the options object. How much of it survives?

**Raj:** `configs`, `confirm`, and `toolConfigs` do; Python spells the last one `tool_configs`. `BetaAbstractComputerToolset20260801` takes them the way the browser class does. Drop the URL policy, the file policy, and the state report, since those exist only for browsers.

**Ana:** And what we learned about starting calls while the response streams?

**Raj:** It applies, along with the browser material on customizing a driver, handling errors, and running without the tool runner. There are a few differences to watch.

**Ana:** We override `execute`. Is that one of them?

**Raj:** In two ways. The argument types change: `name` becomes `BetaComputerMemberName` and `input` becomes `BetaComputerMemberInput`, both imported from `@anthropic-ai/sdk/resources/beta`. Also, the SDK regards the override as implementing `type`, `key`, and `hold_key`.

**Ana:** Which matters because?

**Raj:** The constructor raises a configuration error for those keyboard tools unless we supply `confirm`, the approval callable, or disable them through `configs`. Every tool we implement starts out enabled.

**Ana:** Our own loop fills in results for the calls it skips after a failure. Can that string stay?

**Raj:** No, the browser text is different. For computer calls later in the same turn, the tool runner sends `Not executed: an earlier computer action in this turn failed.` A hand-written loop has to answer with exactly those words.